Addressing a malicious AI-driven attack within seconds, including in novel situations that existing playbooks do not cover, calls for response tooling that can adapt. Anthropic's Zero Trust for AI agents guide attributes this ability to a new generation of Security Orchestration, Automation, and Response (SOAR) platforms, which extend conventional SOAR with adaptive capabilities. The guide's term for that generation is Agentic SOAR.